**Picking up plugin edits while a session is running**

After a developer edits a hook, agent, command or skill in a Claude Code plugin, the running Claude Agent SDK session can take in the edit with no restart. How depends on the language. Python code sends `/reload-plugins` as a prompt within the session, because the Python Agent SDK exposes no method for the job. TypeScript code has one: the `Query` object returned by `query()` offers `reloadPlugins()`.